The `video-sdk/web` skill is part of the partner-built Zoom plugin in Anthropic's knowledge-work-plugins GitHub repository. It gives Claude guidance for developing with the Zoom Video SDK for Web, a JavaScript/TypeScript integration for browser-based video sessions. Its front matter marks it as not user-invocable and lists five triggers:

```yaml
name: video-sdk/web
user-invocable: false
triggers:
  - "video sdk web"
  - "custom video web"
  - "attachvideo"
  - "peer-video-state-change"
  - "web videosdk"
```